Some procedural knowledge, in the view of Anthropic's plugin-dev toolkit, is knowledge that no model can fully possess. To supply it for a given domain or task, an author packages specialized knowledge, workflows and tools into a modular, self-contained unit, which works like an "onboarding guide" and moves Claude from general-purpose agent to specialized agent. Such a package is what plugin-dev's skill-development skill, written for authors of Claude Code plugins, calls a skill.